**Claude's five-hour limit**

The five-hour limit, also called the session limit, controls how much you can use Claude within a five-hour period on a paid plan. The period begins when you send your first message, and the limit resets in full five hours after that. If you hit the limit sooner, you can use Claude again once the reset happens. Verified Ultra accounts don't have this limit.